**Where the browser front end of the research analyst lives**

What a user of the `managed-agents/chat-sdk` quickstart sees in the browser is a chat page with a sidebar of sessions and an activity feed of the analyst's tool calls. This front end, part of the Chat SDK × Claude Managed Agents app in the anthropics/claude-quickstarts repository, uses React together with `useChat`, and esbuild is its bundler. A developer who wants to alter that page works in the `web/` directory.